**Update Bundle is a partial update**

Update Bundle, the beta Claude Tag endpoint of the Claude API that edits a Bundle (a named set of access for Claude in Slack), changes only the fields it receives. `display_name`, `description` and `instructions` are all optional, and any field left out stays as it was. Sending null or an empty string clears `description` or `instructions`. This body renames the Bundle and clears its description while leaving the instructions alone:

```json
{
  "display_name": "Release team",
  "description": null
}
```